# Precedence in Claude Code: when an environment variable outranks a setting

Several Claude Code behaviors can be set in more than one place: an environment variable, a settings field, a CLI flag, or an in-session command. The order of precedence differs from one variable to the next, as three examples show.

**Effort level.** `CLAUDE_CODE_EFFORT_LEVEL` sets the effort level on models that support it. It accepts `low`, `medium`, `high`, `xhigh`, or `max`, and the levels on offer depend on the model. The variable wins over the `--effort` flag, the `/effort` command, and both the `modelSettings` and `effortLevel` settings. One limit survives: a `maxEffortLevel` cap still applies. Two further values, `auto` and `unset`, tell Claude Code to send no effort level, which leaves the API to use its own default for the model.

**Session recaps.** `CLAUDE_CODE_ENABLE_AWAY_SUMMARY` overrides whether session recaps are available, taking precedence over the `awaySummaryEnabled` setting and the toggle in `/config`. A value of `0` forces recaps off whatever the toggle says. A value of `1` forces them on when `awaySummaryEnabled` is `false`.

**Chrome integration.** Here a flag has the last word. `CLAUDE_CODE_ENABLE_CFC` starts a CLI session with Chrome integration on (`1`) or off (`0`) and beats the `claudeInChromeDefaultEnabled` setting, but `--chrome` and `--no-chrome` beat both. Claude Code also ignores the value `1` in project and local settings.

The contrast is visible in one launch:

```bash
export CLAUDE_CODE_EFFORT_LEVEL="high"
export CLAUDE_CODE_ENABLE_CFC="1"
claude --effort low --no-chrome
```

On a model that supports `high`, with no lower `maxEffortLevel` cap, this session runs at `high` because the variable overrides `--effort`. Chrome integration starts off because `--no-chrome` overrides the variable.